**Q: My job queue sometimes delivers the same task twice. Do I need to dedupe calls to the Claude Enterprise member sign-out?**

Duplicates are harmless to the call itself. `POST /v1/organizations/users/{user_id}/sign_out` (Admin API, beta) is safe to retry. When nothing is left to end, it still returns 200. Be aware that a repeat is a real sign-out, though: if the person has gained a session, trusted device or OAuth token since the first request, the second one ends it.

Retrying is also the fix for a 503, which means a service the request depends on is temporarily unavailable. Whatever had been ended before the failure stays ended, and sending the request again takes care of the remainder.